**Worked example: assembling a client packet with the PDF.net plugin for Claude**

Suppose a freelance designer has added PDF.net, a Claude marketplace plugin that connects pdf.net to Claude, and wants to prepare one packet for a client. The steps below use features from the plugin's listing, each paired with the tool whose name matches the job. The plugin provides 20 tools in total, and six of them create or transform PDFs.

1. **Create the new documents.** The plugin generates PDFs from a prompt, and its listing gives invoices, contracts and proposals as examples. The designer describes a proposal and an invoice in the chat. The matching tool name is `generate_pdf_document`.
2. **Pull pages from a longer file.** The designer wants only pages 3 to 6 of a portfolio. The plugin splits a PDF by page range, which corresponds to `split_pdf_document`.
3. **Combine the pieces.** The proposal, the invoice and the portfolio pages make three files, well within the plugin's limit of 20 PDFs for a merge. The tool named for this is `merge_pdf_documents`.
4. **Reduce the size.** Compression is a listed feature, matched by `compress_pdf_document`.
5. **Change the format if needed.** Should the client ask for slides, the plugin converts PDFs to PowerPoint, and it also converts to Word or Excel. The corresponding name is `convert_pdf_document`.

The sixth tool in this group, `copy_pdf_document`, is not needed for this packet.